While reviewing a colleague's validation code, Oluwaseun spots two gaps. One check has only two permitted strings for an add-on's reach, and another assumes an employee can hand an add-on only to a group or to the whole company.

Both checks are one case short of what the Claude API's organization Plugins resource defines:

```
PluginReach = "contained" or "privileged" or "remote"
PluginShareTarget = PluginTargetOrganization or PluginTargetRBACGroup or PluginTargetOrganizationMember
```

`PluginReach` has three values: `"contained"`, `"privileged"` and `"remote"`. `PluginShareTarget` has three forms as well, and the third, `PluginTargetOrganizationMember`, is the one the code missed. The three forms line up with the shares that the owner of a member-owned Plugin can have given: to every member of the organization, to an RBAC Group, or to one member. Oluwaseun asks for three accepted cases in each check.